**One dash or two on the config flag? Proxy and client, Docker Compose tunnel.**

One for the proxy, two for the client. A Claude Enterprise MCP tunnel on Docker Compose has two long-running services, and the reference file starts them like this:

```yaml
mcp-proxy:
  command: ["-config=/etc/mcp-gateway/config.yaml", "-tunnel-domain=${TUNNEL_DOMAIN:?}"]
  restart: unless-stopped

tunnel-client:
  command: ["connect", "--config=/etc/tunnel-client/config.yaml"]
  environment:
    TUNNEL_ID: ${TUNNEL_ID:?}
  restart: unless-stopped
```

They differ in more than dashes. `mcp-proxy` receives the tunnel domain as a second flag, while `tunnel-client` begins with `connect` and receives the tunnel ID as the `TUNNEL_ID` environment variable. Both values come from `.env`. The restart policy, `unless-stopped`, is the same on both. The snippet leaves out the other keys that each service needs, such as `image` and `volumes`.